Partners at a venture fund keep many claude.ai projects private. The developer automating fund codes assumes that a script can't touch them and drafts an email asking each partner to label their own by hand.

The email isn't necessary. An Enterprise Admin API key reaches further than a person does: it reads and sets project tags on private projects too. Project tags are the Claude Enterprise labels that classify usage and cost, and their Admin API is in beta for eligible organizations. With the project's ID, the Python call is the usual one:

```python
import anthropic

client = anthropic.Anthropic()  # key from ANTHROPIC_API_KEY

client.beta.organization.apps.projects.tags.update(
    "claude_proj_01KGp4eZNug9ri4kE35RSppq",
    tags={"cost_code": "CC-2075"},
)
```

The primary owner creates the key, with `read:project_tags` for `GET` requests and `write:project_tags` for `POST` requests. The design should account for that reach when deciding who can run the script. Projects protected with trusted devices return a `404` error.